# Reply to a developer: "How do I spend fewer tokens without weakening my agent?"

You described a coding product on Claude Sonnet 5 that edits code in a chat panel and then uses computer use, the capability for operating a user interface, to click through the built app. The two halves have different controls.

For the coding half, look at the shape of the conversation. Your product is an interactive, synchronous agent with many user turns. On Claude Sonnet 5 that kind of agent can differ in token usage and behavior from an autonomous, asynchronous agent that gets one user turn. To get the most performance and token efficiency together, run the effort parameter (the setting that trades intelligence against token spend) at `high` or `xhigh`, add autonomous features such as an auto mode, and require fewer human interactions. As you cut interactions, make sure the first human turn carries the task, the intent and the relevant constraints.

For the clicking half, start with the size of the images you send. Anthropic's internal computer use testing found that 1080p balances performance and cost well. You said cost is your main concern, and particularly cost-sensitive workloads have two cheaper choices, 720p and 1366×768, both with strong performance.

Resolution is not the only setting worth trying there. Experimenting with effort can also help tune how Claude Sonnet 5 behaves during computer use. The ideal combination depends on your use case and comes from your own testing, so take a set of your app's real click-through tasks, run them at each resolution and at several effort levels, and compare results and cost.